One retry routine using exponential backoff can serve as the first response to two different server-side failures on the Claude API. In one, something went wrong at Anthropic, either a temporary service issue or a bug in API processing, and the status is HTTP 500. In the other, demand on the API is high or service capacity has been reached, and the status is HTTP 529. Logs should keep the two codes apart, since the causes differ even though the initial handling matches.